Sending several installation-setting changes for one Plugin in parallel can leave some of them unapplied. The server works through simultaneous writes for the same Plugin in sequence, and it may respond to some with `503` and `x-should-retry: true`. For that reason a Claude Enterprise organization should issue these writes singly. Deletions are included: each request to the Claude API's Remove Plugin Installation Setting endpoint, `DELETE /v1/organizations/plugins/{plugin_id}/installation_settings/{target}`, is one of that Plugin's installation-setting writes.